Fatima's code has fetched the order record that Claude asked for. Her first idea is to paste the record into a fresh prompt, but she suspects there is a proper way to hand it back.

For client-side tools on the Claude API, which are functions run by the developer's code, the output travels in a `tool_result` block. The Claude Cookbook's Python customer service agent recipe (April 3, 2024) sends three messages:

```python
messages = [
    {"role": "user", "content": user_message},
    {"role": "assistant", "content": response.content},
    {
        "role": "user",
        "content": [
            {
                "type": "tool_result",
                "tool_use_id": tool_use.id,
                "content": str(tool_result),
            }
        ],
    },
]
```

First comes the original user message, then Claude's response under the assistant role, then the result under the user role. The `tool_use_id` is the `id` of Claude's `tool_use` block, the block that requested the call, and `str()` converts the result to a string.